Reproducing a computational result that was obtained through the Model Context Protocol (MCP) requires a record of how it was produced, including the parameters used, the versions of the software and solver, and any other inputs. Capturing that record is the subject of "Reproducibility and provenance", one of the in-scope areas of the MCP Scientific Computing Interest Group, the community group for scientific and engineering use cases.